A regional brewery keeps a small web service that answers "OK" or "NO" for recipe changes. Its developer wants Claude, which the brewery uses through Claude Enterprise, to consult something similar before acting on staff requests, and hopes to plug the old service in unchanged.

Inference hooks fit the goal, though the service needs rework. The piece a developer builds in an Inference hooks integration is the AI security server: an HTTPS endpoint that receives the content chosen for checking (prompts and tool calls by default) and answers allow or deny. It has to accept requests in the Inference hooks request schema and reply in the verdict schema, both covered in Anthropic's guide "Develop an Inference hooks integration".

Hosting has rules too: an `https://` URL on port 443, a publicly routable host, and no redirects. Tunnel services such as ngrok are blocked. Inference hooks are available only to Claude Enterprise organizations.